An IT director is comparing ways to roll out Claude Code. Her infrastructure group would like all model traffic to pass through the Microsoft Foundry resource it already operates. Her engineering managers mostly ask about automatic account provisioning and working from a browser or a phone.

These wishes point to different products. Claude apps gateway, a self-hosted service between Claude Code and the model provider, is designed for organizations that must, or prefer to, route inference through their own cloud provider. Meeting data residency requirements is one example of such a reason. An organization without that requirement that wants features such as SCIM provisioning or Claude Code on web and mobile may find Claude Enterprise a better fit.

She therefore settles one question first. If inference has to run through the company's own cloud provider, the gateway matches. If it doesn't, she evaluates Claude Enterprise.